**Do open sessions pick up an organization's switch-off of auto mode?**

A Claude Code session that is already running is covered when its organization turns auto mode off. It picks up the change soon after the next time it enters auto mode. Admins got this wider reach through an improvement to managed settings, which shipped in Claude Code 2.1.341 on December 9, 2026.